**In what order is Claude supposed to use TestDino's tools when working on a manual test run?**

The testdino-manual-runs skill in the TestDino plugin lays out a preferred flow of six steps:

1. `health`, called if the `projectId` is not known.
2. `list_manual_runs`, to discover runs by name, state, release, environment or tags.
3. `get_manual_run`, to inspect one run's metadata and rollup stats.
4. `create_manual_run` or `update_manual_run`, for run-level metadata changes.
5. `list_run_test_cases`, before changing any individual case in a run.
6. `update_run_test_case`, to assign a case, change its result or update elapsed time.

The sequence starts at the project, narrows to runs, and ends with the individual test cases inside a run.